Repeating the setup of the privacy-legal plugin (from anthropics/claude-for-legal) and merely testing its integrations again are separate jobs, and each has its own argument. Going through the interview a second time takes `--redo`. Probing the integrations and nothing else takes `--check-integrations`. Both are added to the command that launches the setup interview in the first place:

```
/privacy-legal:cold-start-interview
```